Sessions in Claude Managed Agents (beta) join two other concepts. The first is the agent, made up of the model, system prompt, tools, MCP servers and skills. The second is the environment, which configures where sessions run. A session is an instance of the agent running within an environment, where it performs a specific task and generates outputs.